**Design note: how the example listeners alert the user**

Listeners in the email-agent demo (anthropics/claude-agent-sdk-demos) are TypeScript scripts that respond to events. They reach the user through `context.notify(message, options)` on the `ListenerContext`, where the options are optional and `priority` can be `"low"`, `"normal"` or `"high"`. Three examples show different weights of response.

**A plain message.** The `daily_summary` listener runs on `scheduled_time`. It passes no options and takes no action on any email:

```typescript
export async function handler(data: { timestamp: Date }, context: ListenerContext): Promise<void> {
  await context.notify(`Good morning! Daily summary for ${data.timestamp.toDateString()}`);
}
```

**A high-priority alert plus a star, decided by content.** `boss-urgent-watcher.ts` (id `boss_urgent_watcher`) handles `email_received`. Two conditions must both hold. The mail has to come from "boss@company.com", and its lowercased subject has to include "urgent", "asap", "important" or "critical". The listener then notifies with `priority: "high"` and calls `context.starEmail(email.messageId)` so that the message is marked for later.

**The same pair of actions, decided by a label.** The `workflow_router` listener, named "Workflow Automation Router", handles `email_labeled` and branches on the label that was added. It stars first and notifies second:

```typescript
if (data.label === "action-required") {
  await context.starEmail(data.email.messageId);
  await context.notify(`Action needed: ${data.email.subject}`, {
    priority: "high"
  });
}
```

The last two listeners end in the same state, with a starred email and a high-priority notice, but they start from different evidence. The boss watcher inspects the sender and subject as mail arrives, while the router ignores both when deciding and waits for the "action-required" label.